**`claudeCode.attachOpenFile`**

`claudeCode.attachOpenFile` is a setting in Claude Code's VS Code extension that turns off sending the open file's path along with your next message. Claude Code 2.1.334 changed when that path is sent. Before the release, it went with a message only after you clicked in the file. Since 2.1.334, it also goes with the next message right after VS Code starts or reloads.